**Q: For QSS monitoring with the Zoom plugin for Claude, the REST API skill is all I need, right?**

Not quite. The QSS monitoring use case in the partner-built Zoom plugin, part of Anthropic's knowledge-work-plugins GitHub repository, lists two skills as needed, and each covers a different part of the job. The `webhooks` skill is for receiving QSS events, since Zoom's Quality of Service Subscription delivers its telemetry as webhook events. The `zoom-rest-api` skill is for the QSS API endpoints. Relying on `zoom-rest-api` alone would leave out the skill listed for event delivery, so plan on using both `webhooks` and `zoom-rest-api`.